Each user gets a separate raw video file, named `video_<username>.yuv`, in the Zoom plugin's Raw Video Capture example for Windows:

```cpp
std::wstring name = user->getUserName();
std::string filename = "video_" + 
    std::string(name.begin(), name.end()) + ".yuv";
```

The code then takes the `IZoomVideoSDKRawDataPipe` returned by `user->GetVideoPipe()` and calls `pipe->subscribe(ZoomVideoSDKResolution_720P, capture)`, where `capture` is the frame-receiving delegate. Only a result of `ZoomVideoSDKErrors_Success` causes the pipe to be saved. Any other result deletes the capture object and erases it from the map of captures. The method that performs these Zoom Video SDK steps is `StartCapture`.